**Keeping hook and server scripts self-contained**

A script that a plugin's hook or MCP server runs avoids a reviewer hold in the Claude plugin directory when it stays self-contained. It shouldn't call other files in the plugin, use command substitutions, install packages, or use launchers such as `uvx` that download and run one. The only shell variable it should use is `${CLAUDE_PLUGIN_ROOT}`, the plugin's installation directory. Otherwise the report lists **Scripts the validator couldn’t follow**.